**Effective ceiling for a connector tool (Claude Enterprise plans)**

The effective ceiling is the limit on what a member whose role is set to "Custom" can choose for a connector tool. Claude takes the most permissive grant across the member's custom roles, compares it with the organization-wide tool policy under Organization settings > Connectors, and applies the stricter of the two. The ceiling is "Always allow" only when both the policy and the highest role grant are "Always allow." In that case the member's personal menu offers Always allow, Needs approval, Blocked, and Always ask if that option is available.